**`--proxy-authorization-command` and `--proxy-authorization-file`**

`--proxy-authorization-command` and `--proxy-authorization-file` are two options of `claude self-hosted-runner`, the Claude Code command for a self-hosted runner. Both were added in Claude Code 2.1.238 on August 20, 2026. They were built for egress proxies (proxies for outbound traffic) that require a freshly issued `Proxy-Authorization` header on every connection.

```
claude self-hosted-runner --proxy-authorization-command
claude self-hosted-runner --proxy-authorization-file
```